**So I'm new to this and curious: I think Mantic has tools for drafting forecasting questions from Claude, and not just for looking at existing ones. Is that correct?**

Yes. Mantic, the forecasting listing in the Claude marketplace, names six tools for drafting forecasting questions. They are `draft_questions`, `create_question_draft`, `get_question_draft`, `list_question_drafts`, `replace_question_draft` and `create_question_from_draft`. Two of the names are easy to confuse: `create_question_draft` and `create_question_from_draft` are separate tools, the second carrying the extra word "from". Singular and plural also vary, with `get_question_draft` in the singular and `list_question_drafts` in the plural. These six are part of the 24 tools that Mantic's listing names in total, alongside tools for forecasts, scenarios, dashboards and search.